**Refactoring walkthrough: extracting a `runTools` helper from a Claude tool loop in Go**

A hand-written tool loop on the Claude Messages API becomes easier to read once tool execution moves into its own function. With the Anthropic Go SDK, the useful questions are what the helper accepts, what it returns and which checks stay with the caller.

The signature follows from the SDK's types. A response is a `Message`, and its `Content` holds `ContentBlockUnion` items, so the helper takes those. What it produces is outgoing data, which uses `anthropic.ContentBlockParamUnion`. Because `ContentBlockUnion` is a flattened struct, the helper calls `block.AsAny()` and switches on `anthropic.ToolUseBlock` to pick out tool calls. Below, `execute` stands for your own function that returns a result string.

```go
func runTools(content []anthropic.ContentBlockUnion) []anthropic.ContentBlockParamUnion {
    results := []anthropic.ContentBlockParamUnion{}
    for _, block := range content {
        switch variant := block.AsAny().(type) {
        case anthropic.ToolUseBlock:
            out := execute(variant.JSON.Input.Raw())
            results = append(results, anthropic.NewToolResultBlock(block.ID, out, false))
        }
    }
    return results
}
```

Two guards remain in the loop, one on each side of the call, both placed after `pause_turn` has been handled:

```go
if resp.StopReason != anthropic.StopReasonToolUse {
    break
}
toolResults := runTools(resp.Content)
if len(toolResults) == 0 {
    break
}
messages = append(messages, anthropic.NewUserMessage(toolResults...))
```

The first guard exists because the helper sees only content blocks and cannot tell whether a call is complete. Any stop reason other than `tool_use` can leave a tool call cut off, so the caller decides whether tools run at all. The second guard covers a rare response that stops with `tool_use` yet contains no tool call. The helper then returns an empty slice, and leaving the loop avoids sending a user message with nothing in it.